**Q: Anthropic's docs show a list of example remote MCP servers. I assume those are official Anthropic services, or at least approved by Anthropic?**

No, neither is true. The example remote MCP servers in Anthropic's documentation are third-party services. They are designed to work with the Claude API, and you can connect Claude to them through the MCP connector, but Anthropic does not own them, operate them, or endorse them. Appearing on the list is therefore not a recommendation from Anthropic. Treat each listed server as another company's product: review that server's security practices and terms yourself, and connect only if you trust it.